Input tokens in a multi-turn conversation can be higher on Claude Haiku 5.5 than on Claude Haiku 4.5 partly because of earlier thinking. Where Claude Haiku 4.5 keeps just the most recent turn's thinking blocks in context, Claude Haiku 5.5 also keeps those of previous turns, and they add to the input. A developer on the Messages API who wants the older blocks removed uses thinking block clearing.